After scaling a no-login MCP server from one container to several, a site reliability engineer at a sports-statistics company realizes that each copy counts requests separately. Her first thought is to give the containers some shared counter.

The abuse-protection reference in the `build-mcp-app` skill, part of Anthropic's `mcp-server-dev` plugin, points elsewhere. Its in-server limiter, a tiered token bucket with one shared bucket for Anthropic's IP ranges and per-IP buckets for other callers, is only a per-replica backstop. Each replica, meaning each running copy of the server, enforces it on its own.

Cross-replica enforcement, the reference says, belongs at the edge, and it names Cloudflare and Cloud Armor as examples. Placing it there keeps the containers stateless. The engineer can therefore leave the in-process buckets in place as a backstop and put the limit that spans all replicas at the edge.